The invoice went up, not down. A construction-bid assistant built on Claude had been given a low-priced sidekick model to skim tender documents and report back to the strong model that writes the bid. The sidekick's own charges look tiny, so the developer cannot see what went wrong.

The extra spending sits on the strong model's side. A strong lead pays roughly an order of magnitude in its own tokens to consume help from a cheap helper, which is why lead-plus-helper teams fail as a way to cut cost. That figure reflects measurements on representative benchmark evals, so the developer should confirm it on the bid assistant's own eval.

Two better experiments are available: let the cheap model do a piece of work instead of the strong one, or run one strong model alone and look for the effort level that keeps quality at lower cost.